Code that reads a beta user profile's external identifier or onboarding time through Anthropic's `ant` command-line tool has found them under `external_user_details` since 2.17.0 (2026-12-07): `external_user_details.reference_id` and `external_user_details.onboarded_at`. Those two fields took over from `external_id` and `external_user_onboarded_at`, which that release dropped. A third field went away as well, along with its type, and `programs` is the one to use in place of that field, `trust_grants`.